`display` is a field in the Messages API thinking configuration that makes Claude Sonnet 5.6 return text in its `thinking` blocks. It is spelled `display_` in Ruby and `Display` in C# and Go. Set it to `"updates"`, which needs the `thinking-display-updates-2026-08-18` beta header, or to `"summarized"`. The interface should then render `text` blocks and non-empty `thinking` blocks in arrival order. A prompt can also ask for progress updates, the notes written between tool calls.